Parsing code that expects a string from the Claude Messages API will meet an array instead. A developer may have sent a simple string in the request, which is allowed alongside the array-of-blocks form, but the reply comes back as blocks. The field with this difference between request and response is `content`.

```json
{"role": "user", "content": "Hello, Claude"}
```

```json
"content": [{"type": "text", "text": "Hello!"}]
```